**Q: Claude in Chrome isn't asking me before each step. It just keeps going. Bug?**

It's expected behavior in the Cowork side panel, meaning the Claude in Chrome side panel when it runs as a Claude Cowork session. Its default mode is "Automatically approve." In that mode Claude works continuously and stops only when an action needs your approval, so it will still pause at those points.

This default belongs to the Cowork side panel, which is used on Pro, Max, Ultra, and Team plans, and on Enterprise plans where an admin has enabled Claude in Chrome and Cowork in the cloud.